**The 24-hour window for allowed apps**

An app that you allowed within the last 24 hours became usable by Claude again when you typed a new prompt, following an update to Claude Code on December 10, 2026. The permission thus carried over from one prompt to a later one inside that window. The update was version 2.1.345, and the feature concerned was computer use on macOS.